**Q: Say I open with "we need to hire a senior PM, fully remote, USD 160–180k." Is Claude's job-post-builder skill going to make me fill in title, location and pay all over again? That kind of thing drives me nuts.**

It isn't supposed to. In Anthropic's small-business plugin, the job-post-builder skill's `gotchas.md` file uses that very message as its example and counts re-asking in Phase 1 as a mistake. Claude is told to extract the role title, location and compensation from the message, confirm them in a single sentence, and ask only for fields that are genuinely missing. The skill requires "one focused clarifying question rather than a long form," and the file says redundant questions break trust and slow the workflow.